Lawyers in multi-client private practice have a skill reserved for their setting in regulatory-legal, a plugin that Anthropic publishes in the claude-for-legal repository. It handles matter workspaces, and the options it offers are new, list, switch, close and none. Use is limited to that kind of practice. The skill is invoked as `/regulatory-legal:matter-workspace`.